**What to send users when your Claude Code marketplace lives on GitHub**

Operators who keep their plugin marketplace in a GitHub repository should tell users two things. First come the prerequisites: `git` installed locally and, if the repository is private, access granted to it. Second is the command, which takes only the organization and repository names and is typed inside a Claude Code session rather than a shell:

```text
/plugin marketplace add your-org/your-marketplace
```